A sponsor's compliance officer reads a disclosure form and finds that one site's investigator holds a patent on the product being tested. What should happen next? The clinical-trial-protocol skill from Anthropic's life-sciences repository describes a conflict management process. The sponsor reviews disclosures, and when it identifies a potential conflict of interest (COI), it assesses whether that conflict could affect data integrity. Four mitigation strategies are listed: increased monitoring, independent data verification, excluding the investigator from the study, and disclosing the COI to the Institutional Review Board (IRB) and in publications. The IRB may review and approve, or it may require additional mitigation. So the officer starts by judging the risk to the data, then considers these options, knowing that removal is one among four and the IRB may ask for more.